# Reference Notes: Versions, Addresses and Search in Claude Code 2.1.6 to 2.1.15

## Versions and installation

Claude Code 2.1.6 added an Updates section to the `/doctor` command. It shows the auto-update channel and the npm versions available, labelled stable and latest.

Later, 2.1.15 added a deprecation notification for npm installations. Affected users were pointed to this command, or to https://code.claude.com/docs/en/setup for more options:

```bash
claude install
```

The other item in 2.1.15 was improved UI rendering performance with React Compiler.

Plugin versions became controllable in 2.1.14. Plugins could be pinned to specific git commit SHAs, which allows marketplace entries to install exact versions.

## Addresses

Version 2.1.7 moved the OAuth and API Console URLs. The old host was console.anthropic.com and the new host is platform.claude.com.

## Search and filtering

Three places in the interface gained a way to narrow what they display.

| Place | Version | How it filters |
|---|---|---|
| `/config` | 2.1.6 | Search for quickly filtering settings |
| `/stats` | 2.1.6 | The `r` key cycles the date range |
| Installed plugins list | 2.1.14 | Typing filters by name or description |

The date ranges in `/stats` are Last 7 days, Last 30 days and All time.